While testing a study-helper app on her iPad, a teacher who codes in her spare time sees behavior from her Claude integration that looks like a bug in the library. She has been collecting notes in a text file because she doesn't know whom to tell.

Her app uses Claude for Foundation Models, the beta Swift package that connects Claude to Apple's Foundation Models framework on the OS 27 betas. Bug reports and feedback about it are welcome, and the place for them is an issue opened on the anthropics/ClaudeForFoundationModels repository on GitHub. She can turn her notes into an issue there. The maintainers triage issues and address them on a best-effort basis, in line with the package being provided as is. An issue is also the right route if she has worked out a fix herself, because the project does not accept external contributions.